**Which ID to use when fetching a flagged message**

Two places supply the ID of a flagged message: the ID that the client received for it, and the ID that a review case lists. Such an ID looks like `msg_...`. To read the flagged message through the Claude API's beta Compliance API, place that ID in the URL of Get Review Item, where it fills the path parameter called `item_id` in `GET /v1/compliance/review/items/{item_id}`.